Someone auditing an e-scooter company's code files a bug: the Ruby support tool sends `type: "json_schema"` to Claude, but the Rust fleet service and the PHP billing page never mention it. Are two of them incomplete?

All three are correct. They use structured outputs, where a JSON schema goes in `output_config.format` and Claude's response follows it. In the Claude Ruby SDK a raw-schema format is a plain hash, so its `type` field is typed out by hand. The PHP SDK's `JSONOutputFormat::with()` and the Rust SDK's `JsonOutputFormat::new()` can be given the schema alone.

```ruby
output_config: { format: { type: "json_schema", schema: schema } }
```

```php
outputConfig: OutputConfig::with(format: JSONOutputFormat::with(schema: $schema)),
```

```rust
let format = JsonOutputFormat::new(json!({
    "type": "object",
    "properties": { "scooter_id": { "type": "string" } },
    "required": ["scooter_id"],
    "additionalProperties": false,
}));
```

The `"type": "object"` in the Rust snippet belongs to the schema itself and is a different field from the format's `type`.